A developer is about to have an agent build an inventory system for a chain of bike shops. The job is too big for one sitting, and she is deciding what the very first run should do before anyone writes code.

The memory tool on Claude Platform, which saves files under `/memories` across conversations through her application's handler, has a pattern for multisession software development. It opens with an initializer session, whose task is to set up memory files before substantive work begins. Three things go in. A progress log tracks what has been done and what comes next. A feature checklist defines the scope of work. A reference points to any startup or initialization script the project needs. The file names are her choice, and the log could begin like this:

```json
{
  "command": "create",
  "path": "/memories/progress.txt",
  "file_text": "Done: nothing yet\nNext: stock lookup\n"
}
```